Faraday is a customer context platform, and it has a connector listed in the Claude marketplace. According to that listing, the Faraday connector lets Claude configure and operate a user's Faraday account in natural language, covering the work from configuration through deployment. The connector cannot be used without a Faraday account. More information about the platform is available at https://faraday.ai.